**A service account that was a member of our workspace got archived, and it vanished from the Claude API's member list for that workspace. Bug?**

No, the endpoint is designed that way. The beta List Service Account Workspace Members endpoint, `GET /v1/organizations/workspaces/{workspace_id}/service_accounts`, omits memberships of archived service accounts from its results, so paging further will not bring the entry back.

Archiving has a different effect depending on what was archived. An archived service account drops out of the list, while an archived workspace makes the whole request return 400. The implicit default-workspace membership is also left out of this list. The endpoint requires an `org:admin`-scoped OAuth access token and does not accept Admin API keys.